Microsoft Entra ID needs its own redirect URI for terminal login to a self-hosted Claude Managed Agents server. The administrator registers `http://localhost/callback` for the native application in place of the usual `http://127.0.0.1/callback`. Developers then add the flag `-listen localhost:0` to the `cma-server-admin login` command, which signs them in through the identity provider and writes their `ant` CLI profile.